**I think the Chatbase connector has a full set of tools for the knowledge my bot is trained on, create through delete. Is that right?**

Yes. Knowledge sources are the links, text and Q&A that a Chatbase agent is trained on, and the Chatbase MCP server for Claude lists six tools for them:

```
chatbase_list_sources
chatbase_get_source
chatbase_get_sources_summary
chatbase_create_source
chatbase_update_source
chatbase_delete_source
```

The set runs from listing and reading sources, through a summary, to creating, updating and deleting them. One condition applies to the last one: delete is off by default on the Chatbase MCP server, and permissions are chosen per resource.